# Design note: what the Auto mode setting controls in Claude for Government

**Starting point.** Members of a Claude for Government organization can't switch to Auto mode by default. Cowork labels this mode **Automatically approve**. An administrator makes it available by setting **Auto mode** to **Allowed** on the Config page.

**Reach.** The setting affects three surfaces. Claude Desktop offers Auto mode in Cowork and in Code sessions, and members can switch the Claude Code command-line tool to it. It also changes how some sessions begin. On models that support Auto mode, new Code sessions in Claude Desktop 2.9939.2 or later start in it, and so do new interactive sessions in the command-line tool 2.1.283 or later, unless another mode is chosen. Cowork has no bypass-permissions mode.

**No per-connector exception.** Auto mode can't be disabled only when one particular connector is attached. If Claude shouldn't use certain tools of a connector that an administrator added, the control is **Tool policy** on the Config page, where those tools can be switched off.

**No per-command alternative.** An administrator might prefer to approve a short list of shell commands for everyone. Chat and Cowork don't support enterprise-wide allowlisting of individual commands. The built-in **Web search**, **Web fetch**, and **Shell commands** tools can be turned on, turned off, or made to require approval, each as a whole. For Code sessions, the **Claude Code** section of the Config page has no list of allowed commands either. Permission rules in a Claude Code managed-settings file on the device can allow individual commands, but they take effect in Code sessions only where the organization's Claude Code settings don't reach those sessions.